**No new look on our Team plan. Admin setting?**

My personal Max account has the redesigned Claude interface, but my work account on Team doesn't. Does our admin need to flip something on?

**Answer:** The plan is the reason. The new look in Claude isn't available on Team or Enterprise plans, so your work account won't get it while your Max account can. It is in beta and rolling out gradually on four plans: Free, Pro, Max, and Ultra. Because the rollout is gradual, even someone on one of those four plans may not have it yet.